Kwabena, a technical writer attached to a developer team, has been asked to improve the explanatory text for each tool on their Python MCP (Model Context Protocol) server. He searches the code for a place to enter it and finds only ordinary functions.

With FastMCP, the MCP Python SDK's high-level framework, a tool function's docstring automatically becomes the tool's 'description' field, so the docstring is what he edits. The Python MCP Server Implementation Guide in Anthropic's mcp-builder skill gives a layout that describes the operation, lists each validated parameter with its type under Args, and states the return value under Returns:

```python
async def service_tool_name(params: ServiceToolInput) -> str:
    '''Tool description automatically becomes the 'description' field.

    This tool performs a specific operation on the service. It validates all inputs
    using the ServiceToolInput Pydantic model before processing.

    Args:
        params (ServiceToolInput): Validated input parameters containing:
            - param1 (str): First parameter description
            - param2 (Optional[int]): Optional parameter with default
            - tags (Optional[List[str]]): List of tags

    Returns:
        str: JSON-formatted response containing operation results
    '''
```